**Setup token versus connect token: which one hurts more to lose on a Claude Enterprise MCP tunnel?**

They expose different things, so compare them by what the holder can do. A connect token is the credential that your clusters or hosts use to stay connected, and whoever copies it could take requests meant for your MCP servers. A setup token gives control over trust: until it is revoked, its holder can add a certificate authority (CA) to the tunnel or revoke one. A CA added that way stays active after the token is revoked. Either leak calls for a response, which an Owner starts immediately on the tunnel's page. If both kinds could be exposed, check when to respond to a compromise.